**Is new thinking affected by an earlier edit?**

No. Suppose an application on Claude Sonnet 5.6, a model with preserved thinking, alters a message partway through a conversation. Reasoning that Claude writes after the alteration is valid, and so is reasoning that sits ahead of the altered message. What goes invalid is the thinking that was already in the history and came after the edit point. This is how the prefix check works in the Claude API: it compares each returned thinking block's preceding `system`, `tools`, and messages.